Six features arrived together when Anthropic moved its dashboards product to general availability, and two of them carried a beta label. The beta pair was live sharing and certified queries. Alongside them came tracked changes, caching, design systems, and data stories. The Claude changelog described all six as additions to the product that had been known as Claude Dashboards and was renamed Claude Data in the same release.